**Q: I'm new to Claude Cowork and a colleague told me to "just use slash journal entry" for close. What is that?**

Your colleague means `/journal-entry`, a skill in the Finance plugin for Claude Cowork. It prepares journal entries for month-end close with proper debits, credits, and supporting documentation. The skill is one of eight close-week skills that come with the plugin. It works as a starting point, so you can edit it with your own feedback until it follows your standards. If your admin manages plugins and the Finance plugin isn't available to you yet, you won't have the skill, but a plain reconciliation prompt in Cowork can still draft the entries.